`~` is not expanded by the SDK in the working directory path of a self-hosted Claude Managed Agents (beta) worker. This matters on macOS, where you create `~/workspace` because `mkdir` can't create `/workspace` on the read-only root volume. Print the full path first:

```bash
echo ~/workspace
```

Use the printed path wherever `/workspace` would appear, such as the `workdir` argument of the Python SDK's `EnvironmentWorker`.